An outdoor cinema decides each evening whether a screening goes ahead, and its staff assistant needs to know what the sky is doing right now. The developer connected a conditions feed to Claude through the Claude API and called the function `weather`. A colleague reviewing the code asks whether it returns the present reading, tomorrow's outlook or last month's rainfall, because the label doesn't say.

The label is the `name` field of a tool definition, the JSON object that presents a function to Claude. Anthropic recommends specific tool names, and `get_current_weather` is better than `weather`. The longer form states the action and the scope:

```json
{
  "name": "get_current_weather",
  "description": "Get current weather for a location. Call this when staff ask about conditions right now.",
  "input_schema": {
    "type": "object",
    "properties": {
      "location": {"type": "string", "description": "City and state"}
    },
    "required": ["location"]
  }
}
```

Other clear, descriptive names follow the same pattern, such as `search_database` and `send_email`.